**Q: Our team's been putting all Files API uploads in the Default Workspace. Only people we add to it can reach them, correct?**

No, the Default Workspace is open more widely than that. Every service account can use it, and so can every user whose organization role allows API access. They get the Default Workspace in addition to any workspace that you add them to.

This matters because the Claude Files API scopes files to the workspace, and any API key with access to a workspace can access every file uploaded there. Uploads in the Default Workspace are therefore within reach of all those accounts and users.

For files that must stay separate, keep them in their own workspace and access them only with keys scoped to that workspace.